**Prefilling explained**

Prefilling is the practice of writing the beginning of an assistant message yourself and letting Claude carry on from those words. A developer might supply `Here is the requested summary:\n` so that Claude went straight into the summary. Most uses of prefilling are no longer necessary, since model intelligence and instruction following have advanced. In the Claude API, Claude 4.6 and later models and Claude Mythos Preview answer a prefill on the last assistant turn with a 400 error, while earlier models still support it.